**Q: Does Claude computer use still need a beta header? Starting fresh with Claude Sonnet 5.6 on Bedrock.**

It depends on the tool version, and the one you need has no header. Computer use is generally available on the Claude API, Claude Platform on AWS, Amazon Bedrock, Google Cloud Vertex AI and Microsoft Foundry, and `computer_toolset_20260801` is the GA version that needs no beta header. The earlier tools, `computer_20251124` and older, remain beta on all five platforms.

For your model the decision is already made. Claude Sonnet 5.6 rejects the earlier tools, and so does Claude Opus 5.6. That holds on Bedrock too, so use `computer_toolset_20260801` from the start.